Three rounds into improving a Claude-powered code review bot, a developer sees the score drop and cannot remember exactly which lines the last edit touched. Undoing it from memory risks losing earlier gains.

The `/claude-api hillclimb` workflow, a loop of changing an app and rerunning a fixed eval, avoids this by saving a diff every round. The round edits the actual files in the codebase and writes the diff to `vN/change.patch`, where `vN/` is that round's directory. With the patch on disk, a change that hurts the score can be reverted cleanly.

Some rounds add a file that never existed, such as the review bot's first skill file. A brand-new artifact has no prior version to compare with, so it is diffed against `/dev/null`.